# Vague Versus Imitable: What Counts as a Usable Voice Profile

Anthropic's Small Business plugin keeps the business owner's writing voice in `small-business/shared/voice-profile.md`, and that file rejects loose descriptions. It calls "friendly and professional" useless because the phrase fits every business email ever written. A profile has to be specific enough that anyone reading it could write as the owner.

The file lists ten traits to capture. The right column shows the precision it expects, drawing on its own prompts and its sample owner, Ray Okonkwo.

| Trait | Precise capture |
|---|---|
| Greeting | "Hi Dana," vs "Dana —" vs "Good morning Dana," |
| Sign-off | Exact wording, full name or first only: "Thanks, Ray" |
| Sentence length | An average, and long or clipped: Ray averages 11 words |
| Contractions | "I'll" or "I will" |
| Exclamation marks | Frequency: Ray used 2 in 22 emails |
| Directness | Whether the ask comes in line 2 or line 6 |
| Product language | The owner's name for their service: "a service plan" |
| Regionalisms | Local phrasing and trade slang |
| Formality | First names immediately, titles, or neither |
| Never-dos | Words and structures absent from every sample |

Nine of these traits describe what an owner does. The tenth describes what the owner avoids, and the file ranks it as the most important. If an owner has never once written "circle back," "reach out to see if," or "hope this finds you well," the file says any of those phrases is an instant tell that someone else wrote the message.